Whether a new model really makes a product better is a question that most teams shipping AI agents are unable to answer, according to Anthropic. The company makes this claim when describing a webinar on claude.com from its Applied AI team about evaluating agents, called "Evals for AI Agents: How Product Builders Get the Most Out of Every New Model".